# Decision guide: which Anthropic CLI version does an admin task need?

Find the task, then confirm that the installed Anthropic CLI (`ant`) is at least the version that added it.

| Task | Added in | Released |
|---|---|---|
| Update workspace rate limits through the Admin API | 1.43.0 | 2026-10-19 |
| Call Claude Tag endpoints (Claude Enterprise organizations) | 2.3.0 | 2026-10-23 |
| Use generally available (GA) methods for analytics, spend limits and RBAC | 2.5.0 | 2026-11-02 |
| List workspaces with the `ids` filter | 2.6.0 | 2026-11-04 |
| Work with Microsoft Foundry | 2.6.0 | 2026-11-04 |
| Sign organization members out everywhere | 2.7.0 | 2026-11-05 |
| Use `reply_mode` in Claude Tag Slack channel settings | 2.9.0 | 2026-11-10 |
| Set a Claude Tag Bundle's instructions with Update Bundle | 2.10.0 | 2026-11-16 |
| Use Claude Code managed settings in the Admin API | 2.12.0 | 2026-11-19 |
| Use External Storage (Admin API beta) | 2.13.0 | 2026-11-23 |

**If the work chains commands together,** two releases matter. Version 2.5.0 let the CLI fill request IDs for RBAC (role-based access control) and spend limits from piped output. Version 2.10.0 let it fill Claude Tag bundle and target IDs from output.

**If the work reads a Bundle's instructions,** choose 2.10.0 or later, since that release began returning instructions on Bundle.

**If the work must stay outside beta,** note that External Storage was added to the Admin API beta.

**If several tasks apply,** take the highest version among them. An administrator who signs members out and also handles Claude Code managed settings needs 2.12.0.